**Looping over batches until Claude's turn ends**

One long turn can span several Claude Message Batches. The cycle has two steps: check the finished batch's results for a pause, then promptly create a new batch that carries the token from the paused response. The developer keeps cycling until the turn is over. Streaming stays off for these requests because the Message Batches API doesn't support it. This loop is how Resumable Messages, the beta behind the `resumption-2026-10-08` header, resumes work in batches.